An update that changes a Claude Managed Agents (beta) agent creates a new version, and each version is immutable. A session request can therefore name a version along with the agent's ID. In the Java SDK, read the two values from `agent.id()` and `agent.version()`, put them into `BetaManagedAgentsAgentParams.builder()`, and give the built reference to `SessionCreateParams.builder().agent(...)`.

```java
var agentRef = BetaManagedAgentsAgentParams.builder()
    .id(agent.id())
    .version(agent.version())
    .build();

var session = client.beta().sessions().create(SessionCreateParams.builder()
    .agent(agentRef)
    .environmentId(environment.id())
    .title("Versioned session")
    .build());
```